**Updating Python code that still uses `ClaudeCodeOptions`**

Older Python code that builds its configuration with `ClaudeCodeOptions` needs that class name changed to `ClaudeAgentOptions` when it is upgraded. The rename arrived at version 0.1.0 together with a merged system prompt configuration and explicit settings control, and that version also introduced session forking and programmatic subagents. These changes apply to anyone moving from the Claude Code SDK, meaning versions below 0.1.0, to the Claude Agent SDK for Python.

```python
from claude_agent_sdk import ClaudeAgentOptions

options = ClaudeAgentOptions(max_turns=1)  # class formerly named ClaudeCodeOptions
```